**Briefing: the signals Brand Voice uses to spot useful brand documents**

Keyword queries are only part of how the discover-brand skill in Tribe AI's Brand Voice plugin finds a company's brand materials. Its search tips also rely on four kinds of signal.

**Recency.** In both Box and Google Drive, recently modified brand documents point to the latest version. In Atlassian Confluence, recently updated pages deserve a check because brand guidelines evolve.

**Attention and approval.** A Confluence page with many watchers indicates important shared content. In Slack, messages pinned in #brand and #marketing often contain approved brand resources or decisions.

**Ownership and sharing.** Google Drive can be searched by owner, and choosing marketing team members surfaces brand-owned content. Team-wide shared drives are a frequent home for brand materials there. The Box equivalent is to check folders with company-wide access and folders shared with the marketing or brand team.

**Structure, labels and format.** Notion material can be found through pages tagged "brand", "marketing" or "style", through databases titled "Brand Assets", "Marketing Resources" or "Content Library", and through a search for the company name plus "brand", which targets company-specific guidelines. Confluence spaces often have hierarchical page trees, so the tip is to locate the brand root page and explore its children, and also to search attachments for uploaded PDF brand guides. Box metadata search filters by content type or custom attributes. On Google Drive, Docs and Slides are common formats for living brand documents, and Slides presentations should be checked for brand overview decks.